At a grain cooperative, an office worker checks a buyer's website for posted bids each morning, then keys scale tickets into an installed desktop program. The co-op's developer wants Claude to take over both routines and wonders whether one ability covers them.

Claude Platform offers a tool for each environment. The browser use tool navigates, reads, and interacts with webpages in the co-op's own browser environment, which matches the bid check. The computer use tool takes screenshots and controls the mouse and keyboard in a desktop environment, which matches the scale-ticket program.

Neither runs on Anthropic's infrastructure. Both are Anthropic-schema client tools: Anthropic publishes the schema and trains Claude on it, while the application does the execution. Claude responds with `stop_reason: "tool_use"` and one or more `tool_use` blocks, and the developer's code performs each action and returns a `tool_result`.